**Our IP allowlist has IPv4 ranges only. Enough for Claude Desktop?**

Not since v19.28495.1. That Claude Desktop release, dated 2026-12-15, changed how sessions connect: they started trying IPv6 and IPv4 addresses in turn, and usually IPv6 comes first. The method is known as Happy Eyeballs and is defined in RFC 8305.

Because a session can now connect over either address family, an allowlist that holds only IPv4 ranges is incomplete. Any organization that uses an IP allowlist needs to add both its IPv4 ranges and its IPv6 ranges.